**Decision guide: what to tell Claude Cowork before it starts**

Many tips in Anthropic's Claude Cowork product guide concern information given at the start of a task. What to supply depends on the job.

**If you want a research brief,** describe who the reader is and which decision the brief should support, in addition to the topic. Ask for citations at the same time, because the guide warns that adding them after the fact is painful.

**If the research folder is large,** add a request that Claude Cowork share its plan before it begins. The guide's reason is that you can then correct course early.

**If you are preparing for a meeting,** name the people, the topic and the timebox. The guide says the synthesis becomes more useful the more specific you are about the decision the meeting concerns. It also suggests requesting the "top three" items, which forces better prioritization than asking for a dump of everything.

**If you are triaging an inbox,** begin with a quick rundown of the people and projects that matter. The guide's sample line is "anything from the board or referencing a sales pipeline dashboard should escalate to me first." It says such context separates signal from noise far more accurately than category rules alone. Lacking it, Claude Cowork must infer importance from sender domains and subject lines, an approach that handles obvious cases and misses nuance.

**If you are comparing options across documents,** define the criteria up front. Left without them, Claude Cowork will choose reasonable criteria of its own, and the guide cautions that they "may not be your reasonable ones."